Severity ranking is how findings are ordered in an eval audit report, the summary written after checking an eval that compares models, prompts or configurations on the Claude Platform. It has two levels. The report leads with problems likely to make the numbers actively misleading, such as infrastructure errors scored as failures or a data split selected by score. After those come the problems that add noise or limit how far the results generalise but do not flip the conclusions drawn from them.